**How should my loop decide it's time to start a background summary?**

*I've been comparing `input_tokens` to a limit. Is that enough for background compaction on the Claude API?*

Two additions. Count the output tokens as well, since the reply gets sent again in the next request. And because background compaction (beta) lets the conversation run while a summary is being written, check that no compaction request is already pending. In the Python SDK, `response` is the latest reply, `pending` holds any in-flight compaction request, and `COMPACT_AT_TOKENS` is a threshold you set near your real input budget:

```python
conversation_tokens = response.usage.input_tokens + response.usage.output_tokens
if conversation_tokens > COMPACT_AT_TOKENS and pending is None:
    sent = len(history)
    # start the compaction request here
```